# Worked example: assessing MCP Apps before adopting it

A developer runs several Model Context Protocol (MCP) servers and is considering MCP Apps, the official extension for interactive user interfaces over MCP. She has four questions, and she checks each against what the MCP Apps Working Group has set out in its charter (initial version 2026-05-21).

**Will upgrades break her apps?** The group counts it as success when breaking changes are rare and documented, and when an appropriate deprecation and migration path comes first. It also aims to keep the extension specification, SDK, reference host and examples actively maintained, and to triage specification and SDK issues responsively.

**What protects users inside a host?** A conforming host is expected to implement the documented requirements for sandboxing, permissions, content security policy and auditability. The success criterion names the conformance suite as the way that this is verified.

**Many of her tools need similar views. Is anyone addressing that?** The charter has an item for view sprawl across tools and servers, which points toward reusable and independent views. @mstoiber-oai, @idosal and @liady champion it, and its status is In Progress.

**Is there support for app authors?** Developer experience and ecosystem adoption, championed by @idosal, is the one headline workstream with the status Maintained. It spans the reference host, authoring tools, examples, documentation, accessibility and discovery coordination.

She records the first two answers as stated goals of the group and the last two as workstreams, and she plans her views without assuming that the reusable-view work is complete.